**Q: We're on Infor CloudSuite Industrial. It's all Infor, so I assume the M3 connector in Claude for Manufacturing will work for us too?**

It won't. The Claude for Manufacturing plugin states that Infor CloudSuite Industrial and Infor LN are different products from Infor M3. Its ERP connector, described in `shared/erp-connectors.md`, covers exactly two systems: Oracle NetSuite and Infor M3.

CloudSuite Industrial and LN stay in the plugin's `custom-connector` registry instead. A plant without a connector still has a route in: the plugin's README says eleven of the twelve skills work with no connectors, running from scheduled exports such as a folder of CSVs.